If a Claude API handler reports "rate limited" when the monthly spend cap has been reached, check the order of its branches. The Messages API sends the spend cap error with a 429, so a general 429 branch listed earlier catches it. Moving the narrow branch above the broad one fixes this. In the latest Python SDK, the narrow class is `anthropic.EnforcedSpendLimitReachedError`, for the code `enforced_spend_limit_reached`:

```python
client = anthropic.Anthropic()

try:
    client.messages.create(
        model="claude-opus-5-6",
        max_tokens=1024,
        messages=[{"role": "user", "content": "Hello, Claude"}],
    )
except anthropic.EnforcedSpendLimitReachedError as e:  # narrow
    print(e.api_message)
except anthropic.RateLimitError as e:  # any other 429
    print(e.request_id)
```